The **Claude Models on Google Cloud (Anthropic managed)** listing in Google Cloud Marketplace is where you subscribe to the Anthropic-run Claude API for Google Cloud projects. Find the listing, click **Subscribe** and complete the purchase flow. Go back to the listing and click **Manage on Console**, which opens the Claude page in the Google Cloud console. For later visits, open `https://console.cloud.google.com/agent-platform/claude-platform`, select your project, and then select **Anthropic managed**.